Two preliminary steps come before a platform on Claude Platform moves a customer's traffic off Enterprise Frontier Safeguards (EFS). The first is checking for refusals: the platform reviews how to serve customers without EFS, because the workspace without EFS can also refuse the customer's requests once their approval ends. The second applies only when the customer holds their own bucket, and consists of asking the customer before any traffic moves.